**Our security lead wants two answers about the custom worker we're building on Google Cloud: what does it log in with, and what do we grant it?**

It logs in with Google Cloud credentials, and you grant it one role. On Claude Models on Google Cloud (Anthropic managed), a self-hosted sandbox for Claude Managed Agents (beta) is served by a worker you write yourself, meaning the process that claims sessions and runs the agent's tool calls. Grant that worker's Google Cloud identity `roles/claude.user` on the project, and it has every permission a worker needs.

Your security lead should also look at where the credentials live. The agent's tool calls execute on your infrastructure, so the worker's credentials must be kept out of their reach.